**Claude Fable 5 at `low` effort on DeepWideSearch**

DeepWideSearch has 220 questions across 15 domains, each combining many-row collection with multi-hop retrieval. On it, Claude Fable 5 with effort set to `low` matched an orchestrator that delegated to a Claude Sonnet 5 worker, at 29% lower cost. Effort is the Claude Platform setting that exchanges cost for intelligence. The `low` setting was also faster than the default effort: 4.5 minutes per problem compared with 7.9. Anthropic ran each configuration 3 times in July and August 2026.